**At what point does the Anthropic org label go on the KMS key? During creation or after?**

For a new key, set it during creation. A Google Cloud KMS key for Claude customer-managed encryption keys (CMEK) takes the label through `--labels=anthropic-org-<ORGANIZATION_UUID>=true` in `gcloud kms keys create`. In the Google Cloud console, click **Additional settings**, then **Add label**, before clicking **Create**. `<ORGANIZATION_UUID>` is your Anthropic organization ID in lowercase, without `org_`.

A key you already have is usable too, provided you add the label first. This command does that and keeps the existing labels:

```bash
gcloud kms keys update <your-key-name> \
  --project=<your-project-id> \
  --location=<region> \
  --keyring=<your-keyring-name> \
  --update-labels=anthropic-org-<ORGANIZATION_UUID>=true
```